The deployment pipeline for a bike-share operator needs a yes-or-no signal that its self-hosted Claude Managed Agents server can use the company's secret manager. One server runs directly on a host and another on Kubernetes, and the engineer planned to test both from a shared build machine.

The check to use is `cma-server validate-store`, which creates, reads, and deletes a test secret under the server's configured name prefix. It belongs where the server runs, with the server's environment, so the shared build machine is the wrong place. On the host, run:

```bash
./cma-server validate-store -config /etc/cma-server/config.yaml
```

On Kubernetes, run the same command as a Job under the server's service account. In both cases a passing run exits with code `0` and its final line says `pass`, which gives the pipeline its signal.